**Claude Code routines after the unified HIPAA configuration**

Claude Code routines that already exist resume on their own when an Owner turns scheduled tasks on in an Enterprise organization that has applied the unified HIPAA configuration. For that reason, review the existing routines before enabling scheduled tasks at Organization settings > Capabilities > Remote sessions. The setting may be labeled Routines rather than Scheduled tasks, depending on the organization.